Rules in a request hook for the self-hosted Agent Proxy in Claude Code should match what the destination server routes on. The hook is a program or script that can block or answer a request before Anthropic's check. The method on the request line is not the only input to consider: a host may also honor a parameter. For such a host, find out how its server reads the `_method` parameter and make the rule follow that reading.